**"Name, label, and remove narrowly" (Binder Gauntlet cluster rule 2)**

"Name, label, and remove narrowly" is the second rule in the cluster guide for Binder Gauntlet (anthropics/life-sciences). Each Kubernetes object the Claude Code session creates gets a name and two labels built from the run id, a short identifier for the design run:

```
name:   <run-id>-<step>-<suffix>
labels: app=binder-design,run=<run-id>
```

Before deleting, the session lists what carries both of this run's labels, then removes objects by exact name. It never deletes by one broad label alone or across namespaces, since in a shared namespace a broad selector removes other people's work.